**Do I have to write code just to try out a prompt?**

*I want to experiment with wording for a Claude-based feature before committing to anything. I figured I'd need to install an SDK and script API calls for every tweak. Is there a lighter way?*

There is. The Claude Console, at https://platform.claude.com/, is where developers craft prompts and test them directly in a web browser, so you can work on wording there first.

It is a different site from claude.ai (https://claude.ai), which is meant for people who want to chat with Claude. When you are ready to move from experiments to code, Anthropic's Quickstart shows how to make a first Claude API call in minutes, and the Start building with Claude page covers choosing a model and installing an SDK.